**Counting cache tokens when deciding whether to compact a Claude chat**

To judge whether a tool-free Claude conversation has grown large enough to summarize, count four numbers after each reply: regular input tokens, tokens written to cache, tokens read from cache, and output tokens. The two cache values are guarded with `or 0` so the sum works when they are empty. All four come from the `usage` attribute of the response that the Anthropic Python SDK returns from `client.messages.create`, as the Claude Cookbook's manual compaction example from November 2025 shows:

```python
usage = response.usage
total_input_tokens = usage.input_tokens + (usage.cache_creation_input_tokens or 0) + (usage.cache_read_input_tokens or 0)
total_tokens = total_input_tokens + usage.output_tokens
```